**Q: I see a "setup component" mentioned for the Claude Enterprise MCP tunnel, but I can't find a setup image for release 3.0.0. Am I missing a third download?**

Nothing is missing. In release 3.0.0 of the MCP tunnel stack (December 15, 2026), the setup component ran from the proxy image, `tunnel-gateway` `v1.0.0`. That one image covered both the proxy and setup.

The release listed two images in total, `tunnel-gateway` and the tunnel client image `tunnel-client` `v0.4.9`, alongside the Helm chart `tunnel` `3.0.0`. To confirm the image that ran setup, use the proxy image's digest:

```text
sha256:c146ff0fe686494319ef97252d598165e0ae04f75ab0be15b1639bb4db176593
```

A certificate authority (CA) created by the setup component in that release used ECDSA P-384.